**Worked example: showing search progress while Claude streams**

A terminal tool should display what Claude is searching for as well as the answer. This Python SDK request to the Messages API enables web search by listing `{"type": "web_search_20250305", "name": "web_search", "max_uses": 5}` under `tools`. The simple way to consume it is `for text in stream.text_stream: print(text, end="", flush=True)`. Iterating over events instead exposes the query fragments:

```python
import anthropic

client = anthropic.Anthropic()

with client.messages.stream(
    model="claude-opus-5-6",
    max_tokens=1024,
    tools=[{"type": "web_search_20250305", "name": "web_search", "max_uses": 5}],
    messages=[
        {"role": "user", "content": "What is the weather like in New York City today?"}
    ],
) as stream:
    for event in stream:
        if event.type == "content_block_delta":
            delta = event.delta
            match delta.type:
                case "input_json_delta":
                    print(delta.partial_json, end="", flush=True)
                case "text_delta":
                    print(delta.text, end="", flush=True)
```

Tracing a sample `claude-opus-5-6` stream block by block shows what prints:

- **Index 0, `text`:** "I'll check the current weather in New York City for you."
- **Index 1, `server_tool_use`:** `partial_json` pieces, starting with an empty one, which spell out `{"query": "weather NYC today"}` before the block stops.
- **Index 2, `web_search_tool_result`:** nothing, because this block sends no deltas. The full results ride in its `content_block_start`, and `content_block_stop` follows immediately.
- **Index 3, `text`:** the opening of the answer. The sample's blocks run through index 17.

Displaying the results themselves would require handling `content_block_start` as well.